A restaurant owner with a kitchen and front-of-house crew lies awake wondering exactly when wages go out next and how much money needs to be in the account.

When Gusto is connected, the business-pulse skill in Anthropic's Small Business plugin includes a Payroll section covering the next payroll run. Claude reads it with Gusto's `list_payrolls` / `list_pay_periods` tools and reports the run's date and expected amount. The skill treats that figure as the week's biggest cash commitment. The section appears only if the Gusto connector is available; without it, the skill omits Payroll entirely, so the restaurant owner needs Gusto connected for the date and amount to show up in the report.